Importing shows up in two tool names of a QuickBooks connector for Claude, `quickbooks-transaction-import` and `quickbooks-import-status`. Company and profile information account for two more, `company-info` and `quickbooks-profile-info-update`. Anyone who finds these four identifiers in an automation or skill can match them to the tool list of the "[Retiring] Intuit QuickBooks" connector, whose directory removal date is Dec 22, 2026.